**The Claude SAML app is configured in Google Admin. How do I actually let people in, and how do I know it worked?**

Open the Claude app's settings in the Google Admin console and click "User access." Enable the app for the Organizational Units (OUs) or groups that should use Claude, then click "Save."

Verification has two parts. If you enabled SCIM provisioning, which is limited to Enterprise plans and eligible Console organizations, look at your Claude organization's member list and check that the provisioned people appear. Then have a test user log in through Google Workspace single sign-on (SSO) and confirm that they land in your organization's workspace.